**Cells of an effort sweep**

A cell in a Claude API effort sweep is the set of requests run at one effort setting. Cells match byte for byte apart from `output_config.effort`, and all of them use the same model. Between a `low` cell and a `medium` cell, the whole difference is this:

```
"output_config": {"effort": "low"}
"output_config": {"effort": "medium"}
```

Both values assume a model that exposes effort and accepts those levels with the `thinking` setting being sent.